# Acceptance tests for a switch from Claude Mythos 5 to Claude Mythos 5.2

Claude Mythos 5.2 is available only to organizations verified through Anthropic's verification programs, so confirm access before running these Messages API tests.

**Test 1: model IDs.** Search the code for the old string.

```python
model = "claude-mythos-5"  # Before
model = "claude-mythos-5-2"  # After
```

Pass when no migrated request uses the old ID. If Claude Mythos 5.2 is the executor (the model doing the work) for the advisor tool, which is in beta, the advisor's `model` must read `claude-mythos-5-2` or `claude-fable-5-2`.

**Test 2: tool choice.** Pass when no request forces a call through `tool_choice` `any` or `tool`. The replacements are `auto` with an explicit instruction and `strict: true` tools, or JSON outputs. An organization with customer-managed encryption keys has neither strict tool use nor JSON outputs on Claude Mythos 5.2. In that case, pass when requests use `auto` with the instruction and application code validates the tool input.

**Test 3: history.** This test applies to code that builds the `messages` array itself. Run a full session against `claude-mythos-5-2` and fix each `prefix_binding_mismatch` entry, which marks a thinking block invalidated by a change earlier in the conversation. Pass when none remain, the history only grows at the end, and every `thinking` block returns unchanged on every turn, empty ones too. An append-only history has the added benefit of a warm prompt cache.

**Test 4: baselines.** Repeat the effort sweep, meaning a comparison of effort levels on the workload, and record new cost and latency figures. Pass when system prompts, skills and other carried-over instructions have been checked against "Review prompts and harnesses designed for earlier models".